Using 53% fewer output tokens, roughly half the reasoning budget, Claude Opus 5.5 at medium effort reached 75.7% on a trading exam where Claude Opus 5 at extra-high effort scored 75.0%. Effort here is the setting that governs how much a model reasons, checks, and explores. The test was the 88-question intern exam, taken without tools, of global trading firm Optiver, which found this result.